A platform team is moving its LLM gateway to a new address. Aiko plans to update `inferenceGatewayBaseUrl` on the bootstrap server, the HTTPS endpoint that returns each user's Claude Desktop configuration. Her users already clicked **Allow** months ago, so she assumes the change will pass unnoticed.

It won't on devices that ask for consent, which is the default when `bootstrapUrl` comes from a local configuration file or user-scope registry policy. Claude Desktop records approval per delivered value. If the server later changes an approved value, the **Apply settings from your organization?** dialog appears again, and the inference base URL keys are among those needing consent. Aiko should announce the move beforehand.

List entries are approved as bundles. For a `managedMcpServers` or `allowedPluginMarketplaces` entry, one approval covers the entry's executable-related fields as a unit, so users don't approve those fields one by one.